**Installed `claude-desktop` with `--no-install-recommends` to keep things lean. Not on KDE. Now Claude Desktop never remembers my login. Related?**

Very likely. Claude Desktop on Linux (beta) saves your sign-in in the desktop's keyring. If you installed with `--no-install-recommends`, or on a minimal image that skips recommended packages, apt didn't install a keyring, so on a desktop other than KDE Plasma you may have none. Install GNOME Keyring:

```bash
sudo apt install gnome-keyring
```

Restart the app, sign in, then quit and relaunch to verify that the sign-in stuck. This fix isn't for KDE Plasma, which comes with KDE Wallet; having GNOME Keyring there too makes the two keyrings conflict.